**Hashed or unhashed: choosing a PKCE method for Zoom**

A Zoom app using PKCE (Proof Key for Code Exchange) can either hash its secret verifier with SHA256 or send it unchanged. According to the PKCE guide of the Zoom plugin in Anthropic's knowledge-work-plugins repository, Zoom accepts both, but the unhashed option is weaker and exists for legacy support only, while the hashed one is the recommended choice and is marked as supported by all OAuth 2.0 servers. The unhashed method is named `plain` and should be avoided. The hashed method is `S256`, which the guide says always to set as `code_challenge_method`.

```javascript
// ✅ RECOMMENDED
authURL.searchParams.set('code_challenge_method', 'S256');

// ❌ AVOID (less secure)
authURL.searchParams.set('code_challenge_method', 'plain');
```